Seeing the `anthropic.advisor` thread go idle or terminate does not prove that its advice has arrived. In Claude Managed Agents (beta), that thread runs a consultation with the advisor model, and its `session.thread_status_idle` and `session.thread_status_terminated` events may show up ahead of the advice. Clients that display or log the guidance should key on the delivery itself, which is the `agent.thread_message_received` event. Advisor models aren't available on Amazon Bedrock.